When a member updates a skill or plugin that is already in their organization's library in Claude, the new version does not bypass the owners' controls. It passes through whichever option the owners selected for publishing in admin settings on claude.ai, whether that is Open, Requires review, or Off. Anthropic described this handling of new versions in its claude.com changelog.